When budgeting for requests that provide tools to Claude 4 through 4.6 models, include a token overhead set by model and `tool_choice`. Claude Opus 4.1, Claude Opus 4 and Claude Sonnet 4 add 313 tokens for `auto` or `none` and 315 for `any` or `tool`. Claude Opus 4.5, Claude Sonnet 4.5 and Claude Haiku 4.5 add 496 and 588. Claude Opus 4.6 and Claude Sonnet 4.6 add 497 and 589. The overhead is the tool use system prompt that the Claude API includes automatically.